**We have several scripts hitting the Admin API, and one of them polls the Claude Desktop configuration. If I give each script its own key, does each get its own rate limit?**

No, the limit belongs to the organization. Admin API requests share one allowance of 100 requests per minute per organization, and calls to the `desktop_config` endpoint, which reads and replaces the Enterprise Admin Console configuration for Claude Desktop, count toward it along with your other Admin API traffic. Going over returns `429`. Add up the calls from all your scripts when you choose a polling interval. If a `429` does arrive, the `retry-after` header gives the number of seconds to wait before you try again.